**Q: New to this. Can the web fetch tool on the Claude API open any address at all? I got `url_not_in_prior_context` and don't know what it means.**

It can't open arbitrary addresses. As a security measure, web fetch only retrieves URLs that already appeared in the conversation, in one of three places:

- a user message
- the result of a client-side tool
- an earlier web search or web fetch result

`url_not_in_prior_context` tells you the URL failed that check. Either it never showed up earlier, or it showed up only in sources you excluded with `url_sources`, the optional tool parameter that narrows which of the three places count.

If user messages are still enabled as a source, which is the default, put the URL in a user message. Otherwise, review your `url_sources` settings.